**Live agent output from a Claude Managed Agents session: which endpoint?**

Use the session's event stream:

```
GET /v1/sessions/{id}/events/stream
```

This is the primary way to receive a Claude Managed Agents session's agent output in real time. It is a server-sent events (SSE) stream: the session streams events to you, and you send user messages and tool results in. In the SDK, the matching call is `sessions.events.stream()`, which is preferred over hand-rolled HTTP.

The stream has no replay. Whenever you connect or reconnect, open the stream, fetch `GET /v1/sessions/{id}/events`, and dedupe by event ID before you continue.